Turning off a Claude API key from a shell takes one curl command and no request body. The key's ID goes in the URL, the caller's credential goes in an `Authorization: Bearer` header, and `Content-Length: 0` states that nothing follows the headers.

```bash
curl https://api.anthropic.com/v1/organizations/api_keys/$API_KEY_ID/disable \
    -X POST \
    -H 'Content-Length: 0' \
    -H 'anthropic-version: 2026-10-21' \
    -H "Authorization: Bearer $ANTHROPIC_API_KEY"
```

This empty POST invokes the Disable API Key endpoint, which belongs to the beta organization API.